You ran the delete commands for a Claude Enterprise MCP tunnel's Secrets and leftover setup Job objects, yet one Kubernetes object is still there. If the tunnel stack was installed with Argo CD, open the object that stays, for example with `kubectl edit`, and remove the finalizer named `argocd.argoproj.io/hook-finalizer` from it.